# Enterprise-Managed Authorization for MCP Connectors in Claude

A connector links Claude to a tool that a team already uses, giving Claude the context it needs from that tool. MCP connectors are those built on the Model Context Protocol (MCP). On June 18, 2026, Anthropic announced enterprise-managed authorization, which lets admins provision these connectors for a whole organization through its identity provider (IdP). Okta was the first identity provider supported. Under this arrangement the organization configures authorization centrally, and users receive connector access automatically on their first login.

The feature addresses a specific piece of work. Before it existed, turning on a connector took action at two steps. An admin first enabled the connector for the organization, and afterward every individual user had to authorize it personally. Enterprise-managed authorization streamlines the second of these steps.

In the newer model, an admin authorizes a connector once. Users then inherit access through the IdP groups and roles they already hold, so the connector is present the first time someone opens Claude. Anthropic describes the outcome as "zero-touch connector setup for the end user." The admin still chooses and authorizes the connector, while the employee no longer has a setup task.

Access granted this way is not limited to one Claude product. It stays consistent across Claude chat, Claude Code, and Cowork, so a person entitled to a connector through the IdP has that same access in each of the three.